Arm 2 differs from the baseline in a single setting. It is the middle condition of the three-arm protocol, which validates a Claude API preserved-thinking migration against an eval. The harness keeps all of its history edits unfixed, and `drop_block` is turned on, so on models with preserved thinking, such as Opus 5.5+, `thinking` blocks invalidated by an edit are lost instead of the request failing as under `error`. For this arm, `drop_block` belongs in the eval runner's configuration and never in production code.